# Which Google Compute Engine Tool Fits: Groups, Templates, Reservations and Operations

The Claude marketplace lists a Google Compute Engine plugin at claude.com/marketplace/plugins/google-compute-engine. It is presented as an MCP (Model Context Protocol) server for Google Compute Engine that can be added to Claude, which can then call its tools. This guide covers the nine tools concerned with instance group managers, instance templates, reservations and zone operations. The listing shows tool names alone, so each match below rests on the name.

**If the question is about instance group managers:**
- To enumerate them, the tool is `list_instance_group_managers`.
- For basic information on one, it is `get_instance_group_manager_basic_info`.
- To list managed instances, it is `list_managed_instances`.

**If the question is about instance templates:**
- `list_instance_templates` shows which templates there are.
- `get_instance_template_basic_info` is named for the basic information.
- `get_instance_template_properties` is named for the properties of a template.

**If the question is about a reservation:** the server has two tools, `get_reservation_basic_info` and `get_reservation_details`. The first suits a need for basic information and the second a need for details. No `list_` tool for reservations appears among the names in the listing.

**If the question is about a zone operation:** `get_zone_operation` is the only tool in the listing whose name refers to operations.

Group managers have two `list_` tools and one `get_` tool, while templates have the reverse. Reservations and zone operations are served by `get_` tools alone.